Preparing a year-end review, a general counsel runs her usual status summary and notices that several disputes finished this year are missing from it. She wants to know whether they were lost and how to see them.

Her team uses the Litigation Counsel Plugin (`litigation-legal` in the anthropics/claude-for-legal GitHub repository), where this is the default behavior. The `/portfolio-status` command filters closed matters out of active rollups, the status summaries across the portfolio. Closed matters are meant to stay in the `matters/` folder, and the ledger `_log.yaml`, the source of truth for rollups, covers them too.

To include them, she adds a flag:

```
/portfolio-status --all
```

Plain `/portfolio-status` gives the view without closed matters, and the `--all` form includes them. Like every output of the plugin, the result is a draft for attorney review.